To personalize study sessions, a flashcard coach on Claude Haiku 5.5 re-reads a notes file about the student from disk and pastes it into the opening user message on each call. When the notes change mid-session, earlier reasoning stops being valid.

Haiku 5.5 has preserved thinking: every `thinking` block's `signature` records the top-level `system` prompt, the tools and all earlier messages, and the Claude API requires a match on replay. A changed opening message loses the later reasoning (`drop_block`) or fails the request (`error`).

Anything computed per request in `system` or the first user message is therefore a likely hidden edit. Besides memory or instruction files re-read from disk, the suspects are date or time, working directory, account or user line, git status, feature flags, model or client version strings, and token or turn counters. The coach should resend the opening message unchanged and keep the conversation append-only.